**Got a pattern for turning Zoom GraphQL failures into exceptions in JavaScript?**

Use the `safeQuery` function from the partner-built Zoom plugin's GraphQL reference. The beta API always returns HTTP 200, so the function inspects the parsed body:

```javascript
async function safeQuery(query, variables) {
  const response = await fetch('https://api.zoom.us/graphql', {
    method: 'POST',
    headers: {
      'Authorization': `Bearer ${accessToken}`,
      'Content-Type': 'application/json'
    },
    body: JSON.stringify({ query, variables })
  });
  
  const result = await response.json();
  
  if (result.errors && result.errors.length > 0) {
    const error = result.errors[0];
    console.error(`GraphQL Error: ${error.message}`);
    console.error(`Code: ${error.extensions?.code}`);
    throw new Error(error.message);
  }
  
  return result.data;
}
```

When the `errors` array has entries, it logs the first error's `message` and `extensions?.code`, then throws an Error with that message. Otherwise it returns `result.data`. The `accessToken` variable holds your OAuth access token.